A platform team runs an internal gateway between product teams and the Claude API. It normalizes requests, validates options against a strict schema and trims responses. One product team reports losing Claude's earlier reasoning with no way to see why or change the handling.

Preserved thinking checks that the conversation before a replayed `thinking` block is unchanged. Whatever a gateway, proxy or library rewrites counts as an edit, and its users can neither see nor fix it. The gateway should therefore:

- forward the caller's `anthropic-beta` values unchanged;
- forward `thinking.block_binding` unchanged;
- return the response's `input_transformations` field, which reports drops, to the caller.

The strict schema needs attention too. One that rejects unknown keys prevents a caller from choosing `"drop_block"` for `prefix_mismatch_behavior`, the value that drops a mismatched block and keeps the request succeeding.